The umowy skill in the Lawtern plugin for Claude deals with contracts under Polish law. It covers the analysis, risk audit, editing and preparation of contracts, annexes, settlements, and terms and regulations. Contract types named in the marketplace listing are B2B, IT, IP, SaaS, NDA, body leasing and legal services. The listing adds that Lawtern's answers are informational and do not constitute legal advice.